On a factory floor, a maintenance supervisor is holding a component with no label, no part number and no paperwork. Tracking down what it is could take the rest of his shift, and he wonders whether a phone photo could shorten the search.

One company has done it that way, according to Lina Ochman, Anthropic's Head of U.S. SMB. In her September 10, 2026 article about the Claude SMB Tour, Anthropic's series of workshops for small business owners, she described an industrial systems integrator outside Dallas. Its field technicians photograph an unlabeled part on the shop floor, and Claude identifies it in seconds. Ochman wrote that this was formerly a manual process that took hours. She cited it while describing how tour registrants skewed toward construction, manufacturing, logistics and the trades.